Money a Claude Managed Agents session has already spent sets a floor under any new cap. A budget can be tightened, but only to a figure strictly greater than the consumed list cost; a value equal to it or under it comes back as a 400 error. With $0.12 consumed, for instance, an amount of `"12"` (cents) or less is refused. The floor exists so that no update leaves a session stuck behind its past spend. It applies to `max_list_cost` on `sessions.update` in the `managed-agents-2026-04-01` beta.